**How to add tool support to an MCP client's sampling, as designed in SEP-1577**

Sampling lets a Model Context Protocol server request a model response from the client with `sampling/createMessage`. The steps here follow SEP-1577, created 2025-09-30. It is a Final proposal preserved as a record of the accepted design, so check the current specification before shipping.

1. **Declare the capabilities that the client supports.** Both are optional objects, shown here in TypeScript:

   ```typescript
   interface ClientCapabilities {
     sampling?: {
       context?: object;
       tools?: object;
     };
   }
   ```

   `tools` opens the way for `CreateMessageRequest.params.tools` and `toolChoice`; without it, a request that defines them MUST produce an error. `context` is separate and permits `includeContext` values besides `"none"`, so a client can support tools and omit context.

2. **Treat `toolChoice.mode: "none"` as a prohibition.** The preferred behaviour is OpenAI's, where `tools: [$Foo], tool_choice: "none"` rules out any tool call even though a tool is listed. According to the proposal, the Anthropic API given `tools: [$Foo], tool_choice: {mode: "none"}` may still call `Foo`, which is the behaviour it chose against.

3. **Translate `"required"` for the provider.** For the Gemini API, the function calling mode `ANY` should be the equivalent. The third mode a server can send is `"auto"`.

4. **Check the spec version before returning an array.** `CreateMessageResult.content` MUST NOT be an array before spec version Nov 2025, and this rule is what guarantees wire-level backwards compatibility. The guarantee does not extend to source code: programs that use sampling may break on new SDK releases until they check whether `content` is one block or a list and handle both.